**Interactive approvals with `ant beta:sessions connect`**

`ant beta:sessions connect` lets you answer confirmation requests for a Claude Managed Agents (beta) session interactively from a terminal. The command shows the tool call that is waiting. When you allow or deny it, the command sends the `user.tool_confirmation` event, the same event an application would otherwise send in code to settle a call whose outcome is `ask`.

```
ant beta:sessions connect
```